**I'd love to help build one of the features on the Claude Code GitHub Action roadmap. Where do I start, and can I pitch something that isn't listed?**

Start by opening an issue. The roadmap, ROADMAP.md in Anthropic's anthropics/claude-code-action repository, asks anyone interested in contributing to a planned feature to open an issue to discuss implementation details with the maintainers. Someone wanting to work on cross-repo support or customizable base prompts, for example, would raise it there. Your own idea is welcome too: the maintainers say they are open to suggestions for new features not listed in the roadmap, and they welcome feedback on the features already planned for `v1.0`.